**Confirming that a generated regex has valid syntax**

Compiling a pattern is how a Python code grader can tell whether a model's regular expression is well formed. A pattern that compiles scores a perfect 10, and one that raises `re.error` scores 0. The Claude Academy course "Claude with Google Cloud's Vertex AI" applies `re.compile` to the stripped model output for this purpose and names the helper `validate_regex`:

```python
import re

def validate_regex(text):
    try:
        re.compile(text.strip())
        return 10
    except re.error:
        return 0
```